For a survey-analysis service, a developer is writing a maintenance script that reviews past message batches. The script should handle the results in chunks and report progress after each chunk, so one flat loop over every item doesn't fit.

List methods in the Claude API are paginated, and the Anthropic TypeScript SDK lets code request a single page at a time. Awaiting `client.messages.batches.list()` returns one page, and its items are in `page.data`. Two convenience methods handle the rest: `page.hasNextPage()` says whether another page exists, and `page.getNextPage()` fetches it.

```typescript
let page = await client.messages.batches.list({ limit: 20 });
for (const messageBatch of page.data) {
  console.log(messageBatch);
}

while (page.hasNextPage()) {
  page = await page.getNextPage();
  console.log("Fetched another page");
  for (const messageBatch of page.data) {
    console.log(messageBatch);
  }
}
```

Code that doesn't care about page boundaries can use `for await ... of` on the same list call, which fetches further pages automatically.